While writing the on-call handbook, Noor lists everything on the cluster that expires. One item is the self-signed certificate a colleague made when installing Claude Managed Agents self-hosted sandboxes with the `cma-sandboxes` Helm chart.

The dispatcher pod serves that TLS certificate, and the per-session sandbox pods trust it as their CA. It was issued for 825 days, so renewal has to happen before day 825. The procedure is to run the same creation commands again and then restart the dispatcher:

```sh
openssl req -x509 -newkey ec -pkeyopt ec_paramgen_curve:P-256 -nodes -days 825 \
  -subj "/CN=cma-dispatcher.cma.svc" \
  -addext "subjectAltName=DNS:cma-dispatcher.cma.svc" \
  -keyout tls.key -out tls.crt
kubectl -n cma create secret tls cma-dispatcher-tls --cert=tls.crt --key=tls.key \
  --dry-run=client -o yaml | kubectl apply -f -
kubectl -n cma create configmap cma-dispatcher-ca --from-file=ca.crt=tls.crt \
  --dry-run=client -o yaml | kubectl apply -f -
```

Noor adds a caution to the handbook entry: sandboxes that are already running keep the old CA until they are replaced.